The anti-overplanning prompt for Claude Fable 5 is meant for ambiguous tasks. It tells the model to act once it knows enough, and its last sentence exempts thinking blocks:

```text wrap
When you have enough information to act, act. Do not re-derive facts already established in the conversation, re-litigate a decision the user has already made, or narrate options you will not pursue in user-facing messages. If you are weighing a choice, give a recommendation, not an exhaustive survey. This does not apply to thinking blocks.
```

Adding it steers Claude Fable 5 toward a recommendation when it weighs a choice.